When an answer, objection or opposition is due, when the next hearing or conference falls, when the statute of limitations cuts off (if it applies), and whether a regulator has set deadlines are questions put to the user for every new matter. They are asked in the key dates step, the ninth of ten steps in the `/matter-intake` skill, which belongs to the litigation-legal plugin in Anthropic's anthropics/claude-for-legal repository.